**The hybrid caching pattern for Claude agent loops**

The hybrid pattern is the robust way to cache an agent loop on the Claude API. It has two parts. An explicit `cache_control` marker goes on the final block of the static system prefix, and a top-level `cache_control` field turns on automatic caching for the conversation, which lengthens every turn. The second part can be used only on models and platforms that offer automatic caching; elsewhere that field is rejected.

```json
{
  "cache_control": {"type": "ephemeral"},
  "system": [
    {"type": "text", "text": "<agent instructions>", "cache_control": {"type": "ephemeral"}}
  ]
}
```